**Same request, second try, possibly repeated tool runs**

Before resending a Claude API request whose structured output didn't match its schema, account for server tools: whatever ran during the first attempt can execute once more. The resend is still worth making, because nothing was wrong with the request and a second attempt can succeed. It must be written into the application, as the SDK won't repeat the call. The condition to look for is a `stop_reason` of `schema_enforcement_failed`, available on models later than Claude 5.5.